**I inherited an old app on Claude Haiku 3. Can I keep it running on Bedrock, or do I have to migrate, and how big is the job?**

Amazon Bedrock won't extend its life. Claude Haiku 3 and Claude Haiku 3.5 are both retired there, on the Claude API, and on Claude Models on Google Cloud (Google managed). To move Messages API code from either to Claude Haiku 5.5, first make every change that a Claude Haiku 4.5 migration needs, such as recounting tokens, removing `temperature`, `top_p`, and `top_k`, and replacing assistant prefill (a final assistant turn for the model to continue). Then work through six more areas: the model ID, the code execution tool version, the text editor tool version, stop reason handling, trailing newlines in tool call strings, and your prompts.